A geology graduate student has reloaded the page, started a new chat and tried another network, yet her problem with Claude Science (beta) remains. Her draft message for help reads only "It doesn't work."

When the troubleshooting fixes for Claude Science don't solve a problem, the next step is to contact Claude support through https://support.claude.com/en/articles/9015913. The report should include two things: what she asked Claude, and what Claude showed in response. She replaces her one-line draft with the request she typed and the notice or error that appeared. If her code had failed on a Mac with `Operation not permitted`, for instance, she would quote that text next to the request that led to it.